**I'm hand-rolling a self-hosted integration for Claude Managed Agents, with no SDK helpers and no CLI. Can I return bash output with `user.custom_tool_result`?**

No, that is the wrong event. In a Claude Managed Agents (beta) session with a `self_hosted` environment, your integration is responsible for providing the `agent_toolset` results, and the event for them is `user.tool_result`. The SDK helpers and the CLI send these automatically, so skipping both means that you must send them yourself.

`user.custom_tool_result` has another job. It responds to `agent.custom_tool_use`, the event emitted when the agent calls one of the custom tools that you defined. Keep in mind too that `user.tool_result` applies only to sessions with `self_hosted` environments.